**Is there a dead-letter queue, or at least a "delivery lost" alert, for Claude Managed Agents webhooks?**

Neither exists. Anthropic makes up to three delivery attempts per endpoint for each event. When the final attempt fails, the event is dropped: it is not queued for later, and no signal tells you that it was lost.

Say your database is locked and your handler errors on all three POSTs of a `session.status_terminated` event. That notification is gone, and your records can keep showing the session as active. Managed Agents webhooks are notifications rather than a durable log, so an application that must observe every transition has to reconcile by listing or fetching the resource through the API.